**Handling business-critical files from an AI workflow**

Finding, accessing, uploading, organizing and sharing business-critical files are the jobs that one Claude marketplace listing says its connector makes easy, and it says they can be done directly from an AI workflow. That claim comes from the listing for the Files.com MCP connector, which connects Claude to the user's own Files.com site.